Two decisions are made for every event when Python code displays Claude's thinking summary and reply live: whether a block is starting or growing, and whether new content is summary or answer. Nested `match` statements cover both, the outer on `event.type` and the inner on `delta.type`. This event loop belongs within `with client.messages.stream(...) as stream:`, for a Claude API request sent with `thinking={"type": "adaptive", "display": "summarized"}`.

```python
for event in stream:
    match event.type:
        case "content_block_start":
            print(f"\n[{event.content_block.type}]")
        case "content_block_delta":
            delta = event.delta
            match delta.type:
                case "thinking_delta":
                    print(delta.thinking, end="", flush=True)
                case "text_delta":
                    print(delta.text, end="", flush=True)
```